**Q: Python signature for claiming self-hosted Managed Agents work without running the tools?**

Use `client.beta.environments.work.poller(environment_id=, environment_key=, drain=, block_ms=, reclaim_older_than_ms=, auto_stop=)`. This is the mid-level poller in the Claude Python SDK: it yields `work` items from the self-hosted environment's queue and leaves it to you to decide where each one runs.

```python
import os
import anthropic

environment_key = os.environ["ANTHROPIC_ENVIRONMENT_KEY"]
client = anthropic.AsyncAnthropic(auth_token=environment_key)


async def orchestrate() -> None:
    async for work in client.beta.environments.work.poller(
        environment_id=os.environ["ANTHROPIC_ENVIRONMENT_ID"],
        environment_key=environment_key,
        block_ms=None,
        reclaim_older_than_ms=2000,
        drain=True,
        auto_stop=False,
    ):
        if work.data.type != "session":
            continue
        await start_container(work)  # your own launch function
```

Here `block_ms=None` makes polling non-blocking, `drain=True` ends the loop when the queue is empty, and `auto_stop=False` leaves the stop call to the launched container.